Firmware for a drone-survey company is written in Rust and C++, while a Python service summarizes the flight logs. Adaeze expects to spell out her stack each time she asks Claude Code for Claude API help.

Usually she doesn't have to. The bundled `claude-api` skill detects a project's language from its files and loads the matching documentation. For example, `requirements.txt` points to Python, `tsconfig.json` to TypeScript, and `go.mod` to Go. If a project uses multiple languages, Claude asks which one applies, so in her mixed repository she should expect that question.

Rust, Swift and C++ are unsupported languages for the skill. For those, it provides cURL/raw HTTP examples. Adaeze gets Python SDK guidance for the log service, and raw HTTP examples if the Rust or C++ code needs to call Claude.